**The three phases of a Claude rollout and their gates**

A typical organization-wide rollout of Claude moves through Phase 1, Pilot; Phase 2, Expansion; and Phase 3, Scale and Monitor. The sequence assumes that the Setup and Configuration steps in the Claude Enterprise Administrator Guide are already finished, and each organization adapts the pace to its own circumstances.

The criteria below rely on three terms. Champions are enthusiastic adopters who lead their peers. Skills are instructions that tell Claude how to do a task. Plugins package skills with connectors, which give Claude access to a team's tools.

*Leaving Pilot.* Weekly active users should be above 70% by week 4. Every pilot department should have multiple repeatable use cases, validated and documented, and its champions should be both willing and briefed to run a workshop for their teams. Between pilot and broad rollout, three things usually change: the governance posture (how freely skills and plugins may be created and shared), the set of connectors that security has cleared, and the departments involved, which arrive with champions of their own.

*Leaving Expansion.* Each onboarded department has a maintained plugin with a named owner. A workshop has taken place in every department, and a majority of attendees built or adopted a skill. Requests about connectors and governance travel through a defined process.

*Reaching steady state.* Scale and Monitor ends in an operating rhythm with three signs. Every major department has an owned plugin and an active champion. Champions add new skills to the library faster than the program team does. Quarterly ROI reports rest on business value, not only on time saved.